An engineering manager notices that on some laptops new Code tab sessions in Claude Desktop begin in a different mode than on others, though IT never touched the related setting.

That mode is Auto mode, governed by the managed key `autoModeEnabled`. Claude Desktop v2.9939.2 (2026-09-24) stopped defaulting the key to `false`. Its three states work as follows:

- Unset: the Code tab offers Auto mode, and new Code tab sessions start in it where the model supports it.
- `true`: the same, and Cowork offers it too. Cowork sessions still start by asking before each action, unless the user last picked "Automatically approve".
- `false`: Auto mode is removed from both tabs.

Earlier releases treat an unset key as `false`, so laptops that have not updated keep Auto mode off. To remove it everywhere, IT sets `false` explicitly.